`thinking={"type": "adaptive"}` with `output_config` is the Python SDK form that replaces a thinking budget on Claude Sonnet 5.6. The old call on Claude Sonnet 4.6:

```python
client.messages.create(
    model="claude-sonnet-4-6",
    max_tokens=16000,
    thinking={"type": "enabled", "budget_tokens": 10000},
    messages=[{"role": "user", "content": "..."}],
)
```

The migrated call:

```python
client.messages.create(
    model="claude-sonnet-5-6",
    max_tokens=16000,
    thinking={"type": "adaptive"},
    output_config={"effort": "medium"},
    messages=[{"role": "user", "content": "..."}],
)
```

`max_tokens` stays at 16000 in this example, while `budget_tokens` disappears. Besides `"medium"`, the effort value can be `"max"`, `"xhigh"`, `"high"` or `"low"`.